Setting `max_iterations: 0` in `.claude/ralph-loop.local.md` turns off the iteration limit check, because the limit is tested only for values greater than 0. With a positive value such as 10, the loop ends once `iteration` is greater than or equal to it. At that point the message "🛑 Ralph loop: Max iterations ($MAX_ITERATIONS) reached." is printed, the state file is removed with `rm`, and the script exits 0. This limit logic is in `hooks/stop-hook.sh` of the ralph-loop plugin for Claude Code.